**Letting a vulnerability agent compile the target and confirm crashes**

Reading source code yields suspected memory-safety bugs, while compiling the target with `-fsanitize=address` lets an agent confirm that a crash really happens. The file tools `Read`, `Grep` and `Glob` in the Claude Cookbook's vulnerability detection agent (Python Claude Agent SDK, April 22, 2026) only explore files, and its triage step sets `disallowed_tools=["Bash"]`. To enable compilation on code that you are authorized to assess, place the agent in a sandboxed container and list `"Bash"` in `allowed_tools`.

```python
from claude_agent_sdk import ClaudeAgentOptions

confirm_options = ClaudeAgentOptions(
    model="claude-opus-4-7",
    cwd="/path/to/authorized/repo",
    allowed_tools=["Read", "Grep", "Bash"],  # sandboxed container only
)
```